Go puts the major version at the end of a module's path from version 2 onward. Two Anthropic projects crossed that line together when they reached 2.0.0 and adopted Claude API version `2026-10-21`, so paths written for the earlier releases lack the required ending. For version 2.0.0, the Go SDK is found at `github.com/anthropics/anthropic-sdk-go/v2`, and the `ant` command-line tool at `github.com/anthropics/anthropic-cli/v2`.